One expired credential shows up in the logs of a hotel group's review-analysis service, and the developer's code immediately emails staff that the weekly batch was lost. An hour later the batch finishes.

The batch is a workflow run, a many-piece job the agent starts through dynamic workflows in Claude Managed Agents (beta, `managed-agents-2026-04-01`). When something the session depends on fails (the model, an MCP server, credentials), the platform sends `session.error` on the stream of the thread that hit it. That event alone doesn't end the run.

Two more things must happen for the run to end: the failure has to make one of the run's threads fail, and the workflow has to let that thread failure end the run. The run then closes with `result.error.type` `program_error`. The fix is to record `session.error` for diagnosis and send the email only when `workflow_run.status_ended` arrives with `result.type: "error"`.